**Q: If I skip questions during ip-legal onboarding, am I correct that I get told what's missing before anything is saved as my profile?**

Yes. Before writing the practice profile (the configuration file that every skill in the plugin reads), the cold-start-interview skill in Anthropic's claude-for-legal ip-legal plugin has Claude review the interview and list the questions that were skipped or answered with placeholders. It singles out the enforcement posture, the approval matrix and the portfolio list. The scripted prompt is: "Before I write your practice profile, here's what's still open: [list]. Want to fill any of these now, or leave them as placeholders?" Claude then waits for your answer. The skill forbids writing a profile with silent gaps: each placeholder should be something you deliberately chose to skip, not a question that scrolled past.